`webinar:read:list_registration_questions` covers listing a Zoom webinar's registration questions, according to the granular OAuth scopes reference in the Zoom plugin of Anthropic's knowledge-work-plugins repository. Three related registration scopes appear with it: `webinar:update:registration_question` for updating registration questions, `webinar:update:registrant_status` for updating a registrant's status, and `webinar:write:batch_registrants` for performing batch registration. All four are also listed with an `:admin` suffix and with a `:master` suffix.